Saving one round of unzipping and rezipping is the reason to add Word comments inside an unpacked folder whenever `document.xml` is going to be edited as well, as it is when comment markers are being placed. Anthropic's docx skill (anthropics/skills on GitHub) calls this directory mode. When no such edit is planned, the skill directs Claude to `.docx`-direct mode, which works on the file as it is. Both modes belong to `scripts/comment.py`.

```bash
python scripts/comment.py unpacked/ "Fees & expenses cap is too low"   # unpacked directory
python scripts/comment.py contract.docx "This cap is too low" -o annotated.docx   # .docx file
```